**Who files and who obtains good standing certificates**

State filings are made by an attorney, outside counsel or a registered agent, and good standing certificates are obtained by hand or via the registered agent. Neither job is performed by Claude under Anthropic's claude-for-legal corporate-legal plugin. For certificates, the plugin keeps only the date of last confirmation, and for filings it delivers a tracker plus a to-do list. These limits are stated for the entity-compliance skill, invoked as `/corporate-legal:entity-compliance`.